competitive-mapping, a skill in the Grasp plugin for Claude, produces a competitive map of a market, meaning a picture of how an industry in a given geography splits into archetypes. It has two triggers. The first is an explicit request from the user for a competitive map; the second is the user choosing one in response to a broad market request.